**Conversation content in earlier Claude for M365 error reporting**

Conversation and document content could leave a user's device through error reporting until November 2026. It traveled inside the error's text and the names of files, skills, and connectors, which were part of each report at that time. The affected path was the error reports that Claude for M365, Anthropic's add-in for Office, sent to Sentry for users signed in with a Claude account.